Jar size is a sore point for the maintainer of a command-line changelog writer. The tool already ships an HTTP library, and he doesn't want a second one bundled only to reach Claude.

The Anthropic Java SDK is packaged with this in mind. It consists of three artifacts:

- `anthropic-java-core` holds the core logic and has no OkHttp dependency.
- `anthropic-java-client-okhttp` is the part that depends on OkHttp.
- `anthropic-java` depends on both and exposes their APIs.

Because of this split, the SDK's default HTTP client can be replaced without pulling in unnecessary dependencies. The usual install is `anthropic-java`. The maintainer replaces it with `anthropic-java-core`, writes a class that implements the SDK's `HttpClient` interface, and constructs `AnthropicClientImpl` or `AnthropicClientAsyncImpl` with that new class.